**One person logs in to our app with Claude on a laptop and on a phone. That's two links, each filed under their employer, correct?**

Neither part holds. The lasting link between your app and a Claude account is called a sign-in connection, and each user has at most one with your app. For sign-ins that ask only for sign-in scopes, the connection belongs to the user personally and not to an organization.

In the Claude Console, such a connection has the type `individual`. An organization that linked your app for billing is a separate case, which you manage as a linked customer. Signing in with Claude is in beta, so this behavior can change.